**Q: Am I right that the merchant agent in anthropics/commerce-agents shouldn't call something the cause of a dip unless both the dates and the segment match?**

That's right. The `performance-insights` skill says to check candidate causes against tool data for the same dates. Its examples are campaign windows, stockouts or sell-outs, and price moves applied or pending. Something may be called the cause only when two conditions hold: its timing lines up, and the movement sits in the segment it would affect. If either condition is not met, the merchant agent is to report a correlation instead and name the read that would settle it.